An internal-tools developer at a shipping-container broker once moved an API project to a new encryption key by opening a fresh Claude Platform workspace. Now the company's staff use Claude Enterprise, and she assumes the same trick will work if the key they are about to set up turns out to be a poor choice.

It won't, because the two products handle customer-managed encryption keys (CMEK) at different levels. On Claude Platform, the key from your key management service (KMS) is attached to a workspace, so another workspace can have a different key or none. On Claude Enterprise, the key is added to the organization itself. Once that's done, there is no way within that organization to change keys or to stop using CMEK.

Her checklist should treat adding the key as final and confirm the choice of key with its owners first.